The `/analyze-option-vol` command of the LSEG Financial Analytics Plugin declares its arguments in its front matter:

```
argument-hint: "<underlying e.g. .SPX or EURUSD> [strike] [expiry]"
```

The underlying asset comes first, with `.SPX` and `EURUSD` as the examples, and a strike and an expiry may follow. For domain knowledge on interpreting the volatility surface and analyzing the Greeks, which are an option's price sensitivities, the command refers to a skill named option-vol-analysis.